**Q: Does an environment's `allowed_hosts` list in Claude Managed Agents govern only the sandbox, or do search and fetch obey it too?**

Under `limited` networking it covers the web tools as well, even though they run on Anthropic's servers. When `web_fetch` is pointed at a URL whose host `allowed_hosts` does not match, the call returns an error result. `web_search` handles it differently and omits results that come from unmatched hosts.

So an agent that needs a site under `limited` networking needs that host in `allowed_hosts`. Weigh the side effect before adding it: the list is shared, and a host added for the sake of `web_search` or `web_fetch` becomes reachable from the sandbox too. None of this applies to `unrestricted` networking or self-hosted environments, which do not limit these tools.